Priya runs the help desk at a logistics company and already spends much of her day in Claude. She is tired of switching to a separate browser tab every time a laptop breaks or someone asks for software, and she wants to know whether her IT service work can happen in the same place.

The Freshservice plugin, listed in the Claude marketplace on claude.com, covers this. Its tagline is "Manage tickets, assets, changes, and IT requests," and the listing says it lets users manage IT service requests, incidents and assets directly from Claude. For Priya, that means the broken-laptop incident, the software request and the equipment record can all be handled from her Claude conversation. The listing page has an "Add to Claude" button for adding the plugin.